Months of synced messages have piled up in a consultant's copy of the email-agent demo from the anthropics/claude-agent-sdk-demos repository. She has put off updating the database structure because she fears that the change will wipe the emails she has collected.

The demo's database migrations, the SQL files in `database/migrations` that evolve the email schema, are additive: they don't delete data. The `add-imap-uid.sql` migration shows what that means. It adds an `imap_uid` column for IMAP server UIDs to the `emails` table, and her existing emails stay in place with `NULL` in that column. Emails synced later have their UIDs populated. She can apply it to the SQLite database with one command:

```bash
sqlite3 database/emails.db < database/migrations/add-imap-uid.sql
```